An engineering manager wants a stricter sign-off for database migrations, but first he wants to watch what the requirement would decide for a while. Claude Approvals supports this through the `mode` key of its policy file, `.claude/approvals.yml`.

At the top level, `mode` takes `enforce`, the default, or `observe`. With `observe`, the **Claude Approvals** check shows what the rules would decide, and the setting applies to every rule in the file. His existing rules should stay in force, so he leaves the file enforcing and puts `mode` on the new rule alone. A rule's `mode` defaults to the file's.

```yaml
# under rules
  - purpose: "A migration takes three people."
    paths: ["migrations/**"]
    mode: observe
    verdict: { claude: comments, seats: 3 }
```

Only an enforced rule applies to or covers a file, so this trial rule does neither until he removes its `mode: observe` line.